**Q: What kind of key and which permission do I need to read the list of connectors our members have requested?**

List Connector Requests (`GET /v1/organizations/connector_requests`) accepts two kinds of credentials:

- An Admin API key with either the `read:connectors` scope or the `read:org_audit` scope.
- A Compliance Access Key with the `read:compliance_org_data` scope.

The second option carries a condition: `read:compliance_org_data` is accepted only while the Compliance API is enabled. An Admin API key needs just one of its two scopes.

Whichever key you choose, include the header `anthropic-beta: ce-connectors-2026-09-16`, or the call returns `404`. The endpoint belongs to the Connectors API, which is in beta and limited to Claude Enterprise organizations without HIPAA readiness enabled.